`WebVideoSDK` is the global that the Zoom Video SDK exports when it is loaded from the CDN without a bundler. The CDN build does not export `ZoomVideo`, and the code must read the `.default` property of the global. The `build-zoom-video-sdk-app` skill in the partner-built Zoom plugin, in Anthropic's knowledge-work-plugins repository, shows the pattern:

```javascript
const ZoomVideo = WebVideoSDK.default;
const client = ZoomVideo.createClient();
```